# Three questions behind Claude Tag's access settings

Claude Tag is Claude working in a team's Slack channels with its own accounts in the team's tools. Administrators configure it per scope, meaning the organization-wide Slack page, a paired workspace, or a single channel. Three of its settings are easy to confuse because each answers a different question.

**Who can invoke it?** The Who can tag Claude row on the Claude Tag page decides which people can address Claude Tag at all. The same row appears on the Slack page's Advanced tab under Access, and its Edit button leads back to the setting on the Claude Tag page. For an organization that sits under a parent enterprise organization, that Access group also offers Restrict to your verified domains. On Enterprise, every built-in role already carries the Claude Tag in Slack capability, so with no custom roles defined, the option Only roles with Claude Tag access just confines use to members of the organization. A custom role that grants or withholds the capability narrows it further.

**Where does it answer?** Each scope has an enable switch: Enable Claude Tag in Slack on the Slack page, Enable Claude Tag in this workspace, or Enable Claude Tag in this channel. The Claude Tag version under Advanced matters too. It is New, or Inherit to take the parent scope's value. A scope left on Legacy, the earlier per-user Claude in Slack, replies in channels with nothing but a retirement notice. In channels with guests and in Slack Connect channels (those shared with another company), How should Claude work in channels with guests also applies.

**What can it touch?** Credentials and repositories come from access bundles bound to scopes. Of the three settings, bundles alone control credentials.